# Forum answer: "Where do I download the logo image for my Claude button?"

> I'm adding both Claude buttons from Claude Platform OAuth (beta) to my invoicing app. I expected a logo file to reference from an image tag, maybe one per button. What am I missing?

Anthropic's samples don't reference an image file. The Claude logo is drawn in the HTML itself, as an inline `<svg>` placed inside the link and in front of the label. This is the sign-in sample, `sign-in-with-claude.html`, with the long path data shortened:

```html
<a class="claude-button" href="/auth/claude">
  <svg xmlns="http://www.w3.org/2000/svg" viewBox="0 0 24 24" width="20" height="20" aria-hidden="true">
    <path fill="#D97757" d="..."/>
  </svg>
  Sign in with Claude
</a>
```

Copy the full `d` value from Anthropic's sample in place of the dots. The opening tag sets both dimensions to 20, uses the `viewBox` `0 0 24 24`, and marks the graphic `aria-hidden="true"`. A single `<path>` draws the whole mark, and its `fill` gives the logo its color, `#D97757`.

You also don't need a second logo for Linked billing. The two buttons have the same design, so `link-your-claude-organization.html` repeats the identical SVG, in the identical color, under the same `claude-button` class. To turn the snippet above into the billing sample, replace `/auth/claude` with `/claude/billing/link` and replace "Sign in with Claude" with "Link your Claude organization". Nothing else differs. Both paths are sample values for routes on your own back end.

One more piece is required. Each sample is an `<a>` element that needs the Claude button CSS in addition to the markup, so add that CSS to any page that shows either button.